**`CLAUDE_CODE_DISABLE_ULTRAREVIEW_TRUST_CHECK` in Claude Code**

`CLAUDE_CODE_DISABLE_ULTRAREVIEW_TRUST_CHECK`, set to `1`, keeps `claude ultrareview` from exiting with `Error: Workspace not trusted` when it runs without a terminal or with `CI=true`. Where asking is possible, `claude ultrareview` still asks. The variable requires Claude Code v2.1.309 or later, and from v2.1.314 it also skips the trust check in `/ultrareview` and `/code-review ultra`. Set it in the launch environment rather than a settings `env` block, and only where every review starts in a folder you trust.

```bash
export CLAUDE_CODE_DISABLE_ULTRAREVIEW_TRUST_CHECK=1
claude ultrareview
```